Day 800 is approaching for a ferry operator's timetable agents, and a developer is hunting through the admin tool's subcommands for a way to refresh the certificate that was generated during setup.

On a Kubernetes install of self-hosted Claude Managed Agents, this renewal reuses the install itself. The certificate belongs to the dispatcher, the component that polls the server and hands each session its own sandbox pod. It is valid for 825 days and must be renewed before it expires.

1. Return to the install step named "Create the sandboxes' namespace and certificate."
2. Repeat that step's `openssl` command.
3. Repeat the two `kubectl` commands that come after it.
4. Restart the dispatcher:

```bash
kubectl -n cma rollout restart deployment/cma-dispatcher
```

The environment key is a separate credential with a 365-day life and its own renewal procedure.